Wen, a graduate student, likes to see the exact command an automated tool will execute before letting it loose on her API key. She asks what actually runs for each configuration during the model comparison.

The τ-bench setup guide for the "Picking the Right Model" workshop gives the command that the sweep wraps:

```bash
tau2 run \
  --domain airline \
  --agent-llm anthropic/<MODEL_UNDER_TEST> \
  --user-llm anthropic/claude-haiku-4-5 \
  --num-tasks 20 \
  --num-trials 1
```

It uses the `airline` domain of tau2-bench with 20 tasks and one trial. `<MODEL_UNDER_TEST>` is a placeholder for the model being measured, and the `anthropic/` prefix appears because τ²-bench routes model calls through LiteLLM. The simulated user is `anthropic/claude-haiku-4-5`. Compared with the guide's smoke test, the task count rises from 1 to 20 and the agent model becomes variable. The guide estimates roughly 5-10 minutes per model for a 20-task airline slice.